`uncategorized_transactions` is the "needs attention" signal for a Zoho Books ledger in the month-end-prep skill of Anthropic's Small Business plugin. It counts bank-feed lines that the owner has not yet coded. `list_bank_accounts` with `filter_by=Status.Active` returns it for each bank and cash account, next to `current_balance` and `bank_balance`. Step 2 of the close reports the count per account:

```
Uncategorised bank transactions:   9 across 2 accounts (Operating 7, Savings 2)
```

The "Needs attention" row of the Step 6 summary block carries the same count.